`/vendor-review` is a slash command in the Operations plugin from Anthropic's anthropics/knowledge-work-plugins repository. It evaluates a vendor, covering cost analysis, risk assessment, a contract summary and a renewal recommendation.

```
/vendor-review
```

After invoking it, the user provides the vendor name or contract details, or uploads a proposal. The output is a structured evaluation that contains cost analysis, risk flags and a recommendation.